**Q: When does an MCP skill's `SKILL.md` get fetched?**

It is fetched when the model asks to load the skill. SEP-2640 (MCP Skills Extension, created 2026-04-23) sketches a non-normative host design with a loading tool called `read_skill`, which takes a server name and a `SKILL.md` URI. On a call, the host looks that pair up in its skill registry and routes by origin. A filesystem skill is read from disk. An MCP skill is fetched with `resources/read` against the server it originated from, at that moment and no earlier. The one exception is when the host's cache already holds a verified copy, in which case no fetch is needed. Apart from where the content comes from, the mechanics are the same for both kinds of skill.